A linked user profile on Claude Platform is one that an end customer has connected to their own Anthropic organization in the Verification Portal. It picks up the Anthropic programs that this organization is approved for, and those programs apply to requests that carry the profile's ID. The link grants no approval of its own. Cyber Verification Program access levels are the exception to programs applying after the link: the end customer still has to turn them on for that profile.